**How does Garner Health actually package its engineering workflow in Claude Code? Is it a big custom app?**

It is a plugin. According to Anthropic's August 7, 2026 article "Running auto mode in production," the healthcare technology company Garner Health built a standardized software development lifecycle for its entire engineering organization, and that lifecycle runs in Claude Code as a plugin of standardized skills. Evan Magnussen, Garner's platform engineering manager, said the lifecycle "is really only possible because of auto mode." Auto mode is the Claude Code setting in which a classifier evaluates each action an agent wants to take and blocks those that look potentially harmful, instead of asking a person to approve every command.